At a marketing firm, the campaign team uses Google Drive with Claude all day and doesn't want to be asked each time. Their administrator, Lucia, would like Slack to need a confirmation and wants the interns kept off both.

Connector settings in Claude Enterprise custom roles handle these differences. Connectors link Claude to services that the organization has added, such as Slack or Google Drive. On the Connectors tab of the role editor in Organization settings > Roles, Lucia chooses among Always allow, Always ask (previously named Needs approval), and Blocked. She can apply one level to all connectors, or customize it per connector or per connector tool.

For the campaign team's role she sets Google Drive to Always allow and Slack to Always ask. The interns' role gets Blocked for all connectors. These settings reach only members whose role is "Custom."